The Claude Mythos family has uneven platform coverage for programmatic tool calling, the feature in which Claude's code calls your tools from a code execution container. In the Messages API, the Claude API lists four Mythos models: 5.2, 5.1, 5, and Preview. Claude Models on Google Cloud (Anthropic managed) and Microsoft Foundry (hosted on Anthropic) each list three, namely 5.2, 5.1, and 5. Claude Platform on AWS lists no Mythos model for the feature.